**Reference card: beta headers that Claude Sonnet 5.6 doesn't need**

A beta header opts a Messages API request in to a beta feature. Code written for Claude Sonnet 4.5, Claude Sonnet 4, or Claude Haiku 4.5 might send several that Claude Sonnet 5.6 has no use for. Search the codebase for each string below.

| Header | Starting model | Action |
| --- | --- | --- |
| `context-1m-2025-08-07` | Claude Sonnet 4.5, Claude Sonnet 4, Claude Haiku 4.5 | Remove |
| `interleaved-thinking-2025-05-14` | Claude Sonnet 4.5, Claude Sonnet 4, Claude Haiku 4.5 | Remove |
| `fine-grained-tool-streaming-2025-05-14` | Claude Sonnet 4.5, Claude Sonnet 4, Claude Haiku 4.5 | Replace with a tool setting |
| `output-128k-2025-02-19` | Claude Sonnet 4 | Remove |
| `token-efficient-tools-2025-02-19` | Claude Sonnet 4 | Remove |

**Thinking between tool calls.** Nothing takes the place of the interleaved thinking header. On Claude Sonnet 5.6, adaptive thinking runs between tool calls automatically.

**Tool streaming.** This is the one row with a substitute. The choice moves from the request as a whole to individual tool definitions. Add the following field to each user-defined tool that needs the behavior:

```json
"eager_input_streaming": true
```

Give this row priority if your agent controls a desktop or a browser. A Claude Sonnet 5.6 request that combines `fine-grained-tool-streaming-2025-05-14` with a computer use or browser use toolset returns a 400 error.

**Two extra rows.** The headers dated `2025-02-19` are on the removal list only for code that starts from Claude Sonnet 4.